Guests on Tomasz's Windows podcast-studio app often arrive with the camera off and switch it on minutes later. He wonders which moment his C++ code should react to so that their picture appears.

In the Zoom Video SDK for Windows, that moment is the `onUserVideoStatusChanged` callback. The event-driven pattern in the Zoom plugin's video-sdk/windows skill re-subscribes to each listed user when video turns on or off, and it skips the current user just as it does when people join:

```cpp
void onUserVideoStatusChanged(IZoomVideoSDKVideoHelper*,
                              IVideoSDKVector<IZoomVideoSDKUser*>* userList) override {
    IZoomVideoSDKUser* myself = sdk->getSessionInfo()->getMyself();

    for (int i = 0; i < userList->GetCount(); i++) {
        IZoomVideoSDKUser* user = userList->GetItem(i);
        if (user != myself) {
            SubscribeToUser(user);
        }
    }
}
```

`SubscribeToUser` is the pattern's helper that calls `subscribeWithView` on the user's video canvas. When a video subscribe fails, the skill also points developers to subscribing in this callback.